**How to prepare a ticket for routing with `/ticket-triage`**

Triage means assigning a support ticket a category, a priority and a team to handle it. The ticket-triage skill in Anthropic's customer-support plugin lists best practices for this work, and four of them make a practical sequence to follow before a ticket is handed on.

1. **Read to the end.** Go through the whole ticket before choosing a category. Later messages often add context that changes the assessment formed from the opening message.

2. **Categorize by root cause.** The symptom that the customer describes is not enough to settle the category. The skill's own illustration is a customer who can't log in because of a bug: that ticket is a Bug, not an Account issue, because the root cause drives the category.

3. **Look for duplicates and known issues.** The skill says always to do this before routing. Its duplicate detection process searches by symptom, by customer and by product area, and then compares the ticket against documented known issues. When a duplicate turns up, link the new ticket to the existing one, tell the customer that it is a known issue being tracked, add any new information to the existing ticket, and bump the priority if the new report adds urgency.

4. **Leave internal notes.** Write them so that the next person can pick up the context quickly. State what you have already checked or ruled out, which keeps that person from repeating an investigation that is already done.

With these steps complete, the ticket can be routed by category and complexity to Tier 1 (frontline support), Tier 2 (senior support), Engineering, Product, Security or Billing/Finance.